# Code review: date validation in an MCP `book_flight` tool

**Under review.** A Model Context Protocol (MCP) server rejects a `tools/call` request whose `departureDate` is in the past and responds like this:

```typescript
response: {
  ...
  error: {
    code: -32602,
    message: "Invalid params"
  }
}
```

**Reviewer.** This response is a Protocol Error, meaning a standard JSON-RPC `error`. It matches the "before" case of MCP proposal SEP-1303 (created 2025-08-05, status Final). The pitfall named there is blind retrying: the model in the proposal's example never learns why its date was refused, submits one more past date, and repeats the cycle until failure.

**Author.** What should the server send, and does the wording of the message matter?

**Reviewer.** Send a Tool Execution Error, which is a tool result with `"isError": true` and the message as text content. In the proposal's example, a call with `departureDate: "12/12/2024"` gets back "Dates must be in the future. Current date is 08/08/2025". That message gives the rule together with the current date, and the model follows up with `departureDate: "12/12/2025"`, a future date.

**Author.** Could the change break implementations that are already deployed?

**Reviewer.** SEP-1303 calls it backwards compatible. The protocol structure is not altered, and the proposal only clears up behavior that had been ambiguous. All existing error types and formats remain, and the improvement comes without breaking existing implementations. Protocol Errors still apply to unknown tools and server errors.

**Before merging.** SEP-1303 is a historical record of the accepted design and omits later changes, so compare the patch with the current MCP specification and its changelog.